`last_activity_date` describes a whole group when the Claude API's beta List User Activity endpoint (`GET /v1/organizations/analytics/users`) is called with `group_by[]`. The one supported grouping, `group_by[]=rbac_group_id`, aggregates members per role-based access control (RBAC) group, and each grouped row reports the latest UTC day on which any member of the group was active. In single-day mode that is the requested `date`. The endpoint is for Claude Enterprise organizations using a `read:analytics` API key, and the field is omitted while last-activity reporting is not enabled.